**`meeting-status-changed` and webinar practice sessions**

`meeting-status-changed` is the Zoom Meeting SDK event an app uses to detect a webinar practice session, per the Meeting SDK webinars reference in the partner-built Zoom plugin (anthropics/knowledge-work-plugins). A practice session is something hosts can run before a webinar starts, and attendees cannot join yet while it is running. A `payload.status` of `'practice'` indicates the practice session, and a `payload.status` of `'webinar'` indicates that the webinar is live.

```javascript
client.on('meeting-status-changed', (payload) => {
  if (payload.status === 'practice') {
    console.log('In practice session - attendees cannot join yet');
  } else if (payload.status === 'webinar') {
    console.log('Webinar is live');
  }
});
```